# A checklist for Claude Code plugin authors: is my plugin loading properly?

1. **List a working copy from disk.** Put the loading flag and the list request in one command, because session-only plugins are listed when `--plugin-dir` or `--plugin-url` loads them in that same command.

   ```bash
   claude --plugin-dir ./my-plugin plugin list --json
   ```

2. **Separate errors from warnings.** Load errors are strings in `errors`. Authoring issues and packages that aren't installed are warnings, reported in `notes`. The arrays `errorDetails` and `noteDetails` give one object per entry, with a diagnostic `type` and the names it refers to. From Claude Code v2.1.349, some `errorDetails` objects add a `cause` such as `not-enabled` or `not-cached`.

3. **Confirm which files are loaded.** The `installPath` field is normally the directory a plugin loads from, and built-in plugins have none. If sessions load your plugin in place from its marketplace's folder, consult `readFromFolder` for the source directory instead. The accompanying `folderVersion` is the version loaded from there and may not match `version`. These two fields require v2.1.289 or later.

4. **Retry an unfinished dependency install.** For an installed plugin already at its latest version, the update command can retry that install in the plugin's cached copy.

   ```bash
   claude plugin update formatter@my-marketplace
   ```

   Should the retry fail, expect exit code `1` and `Failed to update plugin "formatter@my-marketplace"` with the reason. Versions before v2.1.287 made no retry and reported the plugin at its latest version.